# How to post a free LinkedIn job with LinkedIn Hiring Pro

LinkedIn Hiring Pro is a plugin listed in the Claude marketplace. It helps eligible LinkedIn members draft, review, and post one free LinkedIn job from Claude. The steps below follow the workflow described in the plugin's listing.

**1. Supply the details of the role.** You share or confirm seven items: the job title, the company, the location, the workplace type, the employment type, the responsibilities, and the skills.

**2. Settle unclear matches and verification.** The listing calls the plugin's link to LinkedIn a connector. When a company or a location is an ambiguous match, the connector can resolve it. Where work-email verification is required, the connector can complete that as well.

**3. Let Claude write the draft.** From the details you provided, Claude drafts a clear job description.

**4. Read the review that LinkedIn opens.** After the draft, LinkedIn opens an interactive review. It shows the complete job together with the applicable Jobs Terms.

**5. Decide whether to publish.** Nothing is posted until you select "Agree and post." A finished draft and an open review do not put the job on LinkedIn, so this selection is the step that submits it.

**6. Check the status.** The connector can show whether the job is live or under review.

Two conditions apply to the whole procedure: the plugin serves eligible LinkedIn members, and it covers one free job.